**A sign-in prompt that points to the wrong place**

Aisha deploys her C# tool server behind a proxy. Clients that arrive without a token are pointed to a wrong address, and the response never says which permission to request.

Both symptoms come from the built-in `401` challenge of the Model Context Protocol (MCP) C# SDK. It carries no `scope`, and behind a proxy its `resource_metadata` URL can be wrong. That URL locates the Protected Resource Metadata (PRM) document, which lists the server's authorization servers. Aisha writes the challenge herself with `OnChallenge` in ASP.NET Core's `AddJwtBearer`:

```csharp
options.Events = new JwtBearerEvents
{
    OnChallenge = context =>
    {
        context.HandleResponse();
        var error = context.AuthenticateFailure is null ? "" : "error=\"invalid_token\", ";
        context.Response.StatusCode = StatusCodes.Status401Unauthorized;
        context.Response.Headers.WWWAuthenticate =
            $"Bearer {error}scope=\"mcp:tools\", resource_metadata=\"{resourceMetadataUrl}\"";
        return Task.CompletedTask;
    },
};
```

`resourceMetadataUrl` holds the full PRM URL. The `error="invalid_token"` part is added only when authentication failed.